**Got an ID token back. Create the user row now?**

*It came straight from `auth.claude.com`, so I figure it's good as is.*

Validate it first. In Sign in with Claude, a beta service, the ID token is the reply `auth.claude.com` sends your back end in Step 3, when you submit the authorization code along with the PKCE (Proof Key for Code Exchange) code verifier that you generated at the start of the sign-in.

Step 4 is validation of that token on your back end. It includes checking `nonce`, the random value you created and stored with the user's browser session in Step 1. Creating a new account, or linking an existing one, is Step 5, and it happens after the token has passed validation.